**Omitting `effort` on create and on update**

`effort`, the optional field in a Claude Managed Agents agent's `model` config object that sets how hard Claude works on each inference call, behaves differently when left out depending on the operation. On create, through the beta endpoint `POST /v1/agents`, omitting it resolves to the default for the chosen model. On update, omitting it leaves the stored value unchanged.

```json
{"name": "Default effort agent", "model": {"id": "claude-opus-5-5"}}
```

The create body above gets the per-model default.